**There's a `#2048` at the far right of one row in `claude agents`. Is that a job number or some status code?**

Neither. In Claude Code's agent view, which is in research preview, a `#N` or `!N` label at a row's right edge links to that background session's pull request or merge request. The `#` form is used for a pull request and the `!` form for a GitLab merge request.

```text
∙ jump physics              Opened PR with collision fix                 #2048  2h
```

In this row, `#2048` points to the pull request the session opened. The label isn't part of the state icon, so look at the icon at the start of the row to learn the session's state.